Get Connector Usage (`GET /v1/organizations/analytics/connectors`) can be called with curl using two headers and no query parameters. The `anthropic-version` header carries the version `2026-10-21`, and the `Authorization` header passes the API key as a Bearer token. The organization must be on a Claude Enterprise plan and the key needs the `read:analytics` scope.

```bash
curl https://api.anthropic.com/v1/organizations/analytics/connectors \
    -H 'anthropic-version: 2026-10-21' \
    -H "Authorization: Bearer $ANTHROPIC_API_KEY"
```